**Reading the `model_does_not_support_mid_conversation_system` error**

Receiving `model_does_not_support_mid_conversation_system` means the Claude Managed Agents (beta) API rejected a `system.message` event, the event that appends system-level context to a session. It is a validation error, and its cause is the agent's primary model, which does not support mid-conversation system injection. Subagent models are not the cause, because the API does not check them for this event.